# Worked example: previewing a recipe card while Claude writes it

A cooking app sends a blog post to Claude Opus 5.6 (`claude-opus-5-6`) on the Claude API and asks for a recipe card. It uses JSON outputs, the structured outputs feature in which a schema sent as `output_config.format` fixes the shape of Claude's answer. The response is streamed so that the card can fill in on screen. In general, JSON outputs stream one key and its value at a time. The four fields behave as follows.

| Field | Schema | What the client should expect |
| --- | --- | --- |
| `title` | short string | The key and its value arrive together |
| `method` | long string | Usually word by word after the first 200 bytes |
| `ingredients` | list of strings | Can arrive all at once, as a list of numbers can |
| `course` | string with `enum` | Can arrive all at once, as strings with `const`, `format`, or `pattern` can |

If the app moved to Amazon Bedrock or to Claude Models on Google Cloud (Google managed), `method` could also land in one piece, because any long string can arrive whole there.

Two pieces of client logic follow. First, the renderer assumes no fixed piece size, since the size might change, and it tolerates silence. During a long pause the API sends `ping` events, and 30 seconds can pass between them. An idle timeout of 30 seconds or less could cut off a healthy stream, so the app sets its timeout above 30 seconds.

Second, the preview stays a preview until the end. The app reads the stop reason in the `message_delta` event before it saves the card, because a refusal or the token limit can end a response early.